Renee's draft instructions buried a document ID in the middle of a sentence and never said how the changes should be saved. She is writing them for a Python server that uses the Model Context Protocol (MCP) and offers a document editing tool.

The text of an MCP prompt, a pre-built instruction template, can set an argument apart in XML-style tags and point Claude to a tool by name. The `format` prompt in Claude Academy's Introduction to Model Context Protocol course does both. A shortened version:

```python
prompt = f"""
The id of the document you need to reformat is:
<document_id>
{doc_id}
</document_id>
Use the 'edit_document' tool to edit the document.
"""
```

The f-string fills `{doc_id}` in between the `<document_id>` tags, and the last line tells Claude to make the edit with the `edit_document` tool.